Lusha, in its Claude marketplace listing, describes itself as a business contacts database and sales intelligence platform. The listing gives three figures for the size of its data: 515M+ verified contacts, 29M+ companies and 26 dated buying signal types. Buying signals are events such as funding rounds or leadership moves, each marked with a date. All three numbers are Lusha's own claims.